A ticket-triage tool for IT help desks is moving from the Claude API to Microsoft Foundry, and its developer is hunting for a Foundry-flavored name for Claude Opus 4.6. None is needed.

The model ID stays the same on five of the six platforms that offer Claude Opus 4.6:

```
claude-opus-4-6
```

Those five are the Claude API, Microsoft Foundry, Claude Platform on AWS, Claude Models on Google Cloud (Google managed), and Claude Models on Google Cloud (Anthropic managed). The string already in the tool's configuration is therefore correct for Foundry too.

The sixth platform is the exception. Amazon Bedrock (bedrock-runtime) identifies the model as `global.anthropic.claude-opus-4-6-v1`. Claude Platform on AWS is a separate entry from Amazon Bedrock and keeps the plain ID.